An engineer at an e-bike repair network is listing failure scenarios for an importer of Access Transparency events. One reads: "Anthropic has a fault while numbering an event. Do we receive it incomplete, or never?"

Neither outcome is how the Compliance API behaves. While an organization is enrolled and its transparency log (beta) exists, each event is appended to the log before the Activity Feed serves it. If a fault stops the feed from obtaining `transparency_log_leaf_index`, the event's position in the log, the feed delays that event. The event is already in the log and is not lost. It appears, index included, once the fault is remediated.

The importer should therefore tolerate late arrivals. An event without the index is not expected when it is dated after log creation and falls inside an enrolled period.